**Worked example: connecting each customer's Notion workspace to a Claude Managed Agents assistant**

A meeting-notes product lets every customer link their own Notion workspace through Notion's MCP server. Managed Agents allows one vault (Anthropic's credential store) per tenant or user, or a single shared vault. Because each customer here has separate tokens, the team picks one vault per customer.

First, the team gets the initial access and refresh tokens. The procedure depends on the MCP server, so they follow that server's documentation.

Second, they create the customer's vault with the SDK call `client.beta.vaults.create(...)` and add a credential with `client.beta.vaults.credentials.create(...)`. MCP credentials are keyed by server URL, whereas environment-variable credentials are keyed by `secret_name`. The credential looks like this:

```json
{
  "display_name": "Notion (workspace-foo)",
  "auth": {
    "type": "mcp_oauth",
    "mcp_server_url": "https://mcp.notion.com/mcp",
    "access_token": "<current access token>",
    "expires_at": "2026-04-02T14:00:00Z",
    "refresh": {
      "refresh_token": "<refresh token>",
      "client_id": "<your OAuth client_id>",
      "token_endpoint": "https://api.notion.com/v1/oauth/token",
      "token_endpoint_auth": { "type": "none" }
    }
  }
}
```

The value `"none"` in `token_endpoint_auth` marks a public OAuth client that has no secret. A confidential client would instead use `"client_secret_basic"`, which sends its `client_secret` by HTTP Basic auth, or `"client_secret_post"`, which sends it in the request body.

Third, when a customer starts a conversation, the backend creates the session with that customer's vault in `vault_ids: ["vlt_..."]`. From then on Anthropic renews the OAuth token through `refresh.token_endpoint` before it expires and substitutes secrets at runtime, so the team writes no refresh logic of its own.